If the author of an Agent Skill script cannot say why a timeout is 47 or a retry count is 5, Claude cannot be expected to work out the right values either. Every configuration parameter should therefore be justified and documented. In Python, `REQUEST_TIMEOUT = 30` can carry a comment that HTTP requests typically complete within 30 seconds, and `MAX_RETRIES = 3` a comment that three retries balances reliability versus speed. Bare lines like `TIMEOUT = 47` and `RETRIES = 5` are magic numbers, also called "voodoo constants" (Ousterhout's law).